Validation results for designed protein binders need to connect to the table in which a team lists its designs. A CSV with per-design results, keyed by the binder sequence, makes that join possible whatever the other table is. One such CSV is required alongside a markdown dossier on nine topics, written from the template `references/dossier-template.md`. Both deliverables are what Claude is told to produce in Part C (Reporting) of the binder-gauntlet skill, which is published in the anthropics/life-sciences repository on GitHub.